`DELETE /v1/skills/{skill_id}` on the Claude API removes an Agent Skill together with every one of its versions when the request lacks the `skills-2025-10-02` beta header. One call does it, and after migrating the result is identical through the SDK's `client.skills` and `client.beta.skills`. Under the beta, the endpoint returned a 400 error while any version existed. Applications that treated that refusal as protection must add a check of their own.